**What's the fix for Claude Tag's "I hit an authentication error and couldn't finish this turn"? And when do I escalate?**

Work through three stages:

1. **Retry.** After a few minutes, the requester mentions Claude in the same Slack thread. The session picks up where it stopped.
2. **Check repository access.** If the message returns on every retry, go through the channel's GitHub checks in order: the repository is granted to the channel, it works in a fresh thread, and the GitHub App installation covers it. Then start a new thread.
3. **Escalate.** If access checks out and the message still recurs, contact Anthropic support at support.claude.com. Include the channel and the time the error happened.